A support team lead notices that her dashboard hasn't updated. She asks the company's analytics agent why it is stale, what caused last month's dip and whether she can be given access to another table.

All three requests fall outside the job as Anthropic defines it in its warehouse skill skeleton, the instruction-file outline published on June 3, 2026 in "How Anthropic enables self-service data analytics with Claude." The second step of its Quick Start Workflow is headed "Out of scope — escalate, don't guess." It lists access requests, pipeline troubleshooting, stale dashboards, root-cause assertions and product/pricing recommendations. For any of these, the skeleton tells Claude to redirect the person to the owning team rather than answer. Under those instructions, the lead would be pointed to the team that owns each matter.